A countdown in a language-learning company's internal console promises "back in 1 second" whenever loading cloud-run sessions fails with 429. The countdown ends, the call fails again, and the promise repeats.

Those calls go to the remote session endpoints of Anthropic's Compliance API. Besides the shared limit of 600 requests per minute, they carry a second request budget, keyed to the parent organization. When this budget refuses a request, `retry-after` is always `1`. That figure is a minimum wait and not the actual reset time, so it makes a poor countdown. Switching to `anthropic-ratelimit-requests-reset` wouldn't help, because any `anthropic-ratelimit-*` headers on that response describe the shared limit instead of this budget.

The console should wait at least the one second, back off exponentially if the 429 repeats, and show staff a plain "retrying" state.